`credentials/<profile>.json` is the file that Claude's `ant` CLI writes credentials to when you sign in with `ant auth login`. The `<profile>` part is the name of the profile, the label under which the CLI stores the sign-in. A second file, `configs/<profile>.json`, is created as well, on the first sign-in for that profile. For example, a first `ant auth login --profile work` produces `credentials/work.json` and `configs/work.json`.